The status on a Claude skill submitted for organization review tells its creator where the submission stands. It has three values: pending, changes requested (shown with the reviewer's note), and published. This applies on Team and Enterprise plans when the organization requires review before a skill enters its library. During the wait, the creator can go on using and editing their copy or withdraw the submission. An email arrives when the skill is approved.